After a move from Claude Opus 4.1, a request to Claude Opus 5.6 can be accepted and then stop generating once the context window is full. The application learns about this from the response's stop reason, so the response-reading code needs a check for it. A Python version looks like this:

```python
response = client.messages.create(...)

if response.stop_reason == "model_context_window_exceeded":
    # Handle context window limit appropriately
    pass
```

The value being matched is `model_context_window_exceeded`.